Limiting Claude Cowork to chosen groups, such as a pilot team, is not possible with built-in roles on Claude Enterprise, since users on a built-in role receive Cowork as soon as it is switched on org-wide. An organization where Cowork is off should leave it that way until its users have moved to custom roles. Group-level control comes from creating custom roles that carry the Claude Cowork capability and assigning those roles to the groups that should have access.